**One set of refresh token guidance for OAuth and OIDC in MCP**

Whether a Model Context Protocol (MCP) deployment uses a pure OAuth Authorization Server or one that also implements OpenID Connect (OIDC), the same refresh token guidance applies to it. This was a deliberate choice: a standalone OIDC-only specification was an alternative on the table, and it lost to a single approach covering both kinds of deployment. The unified guidance is SEP-2207, OIDC-Flavored Refresh Token Guidance, created 2026-02-04.